**Q: My terminal is 80 columns wide. Am I right that `claude-security --tui` will still run, just without the map and panels next to each other?**

Correct on both counts, provided the window is also tall enough. The full-screen view that the `claude-security` command shows during a Claude Security plugin scan needs a window of at least 30 columns and 8 rows, so 80 columns clears the minimum width. The side-by-side layout of the map (your code drawn as dots) and the panels begins at 94 columns. To see both next to each other, widen the window to 94 columns or more.